**Q: My worry with long automated jobs is one early mistake poisoning everything downstream. How does Claude Fable 5 deal with that in Claude Cowork?**

Anthropic's July 16, 2026 article addresses this with a budget example. To build next year's budget from this year's actuals, Claude reads the spreadsheets, pulls the run rates, projects each line, reconciles projections against targets and writes the summary. A run rate misread early would flow into every later projection. Anthropic says Claude Fable 5 plans the workflow before starting and checks results as it goes, so it can catch and correct the number while the job runs. The company also says Claude Fable 5 has a wide lead over its other models on long, complex tasks, which suits Claude Cowork tasks that often have dozens of steps, each building on the last.